**Finding agent lifecycle events in the Compliance API**

To see when agents on the API platform were made, changed, archived or removed, query Anthropic's Compliance API activity feed at `GET /v1/compliance/activities` and filter it with `activity_types[]`. A new agent appears as `platform_agent_created`, and a change to an existing one appears as `platform_agent_updated`. Archiving and deleting have separate types: the first is `platform_agent_archived` and the second is `platform_agent_deleted`.

```
GET /v1/compliance/activities?activity_types[]=platform_agent_deleted
```